**The life of an organization invite in the Claude Compliance API**

The Claude Compliance API keeps an activity feed, read with `GET /v1/compliance/activities`, in which every entry has a `type` naming what happened. An invitation for a user to join an organization can show up under five types: `org_user_invite_sent`, `org_user_invite_re_sent`, `org_user_invite_accepted`, `org_user_invite_rejected` and `org_user_invite_deleted`.

Two of them describe an offer going out. `org_user_invite_sent` records the sending of the invite and has four optional fields: `invited_email`, the address it went to; `invited_role`, the role the person will receive on joining; `invited_seat_tier`; and `invited_rbac_group_ids`, the RBAC groups the person will be added to on joining. `org_user_invite_re_sent` records that the invite was sent again. Its optional fields are `invited_email`, `invited_role` and `invited_seat_tier`, the last two giving the role and seat tier that await the person on joining.

The other three describe what became of the invite, and they refer to it by its tagged ID in the optional `invite_id` field. `org_user_invite_rejected` means the invite was rejected, and `org_user_invite_deleted` means it was deleted. `org_user_invite_accepted` adds `rbac_group_ids`, the RBAC groups the user was added to on acceptance, as confirmed by the group service.

The two group fields differ in tense. `invited_rbac_group_ids` states what will happen, while `rbac_group_ids` states what was confirmed. A missing `rbac_group_ids` has two possible explanations: the invite carried no groups, or the row was written before this information was recorded.